**Looking up one Managed Agents agent by ID**

A developer who holds the ID of a Managed Agents agent and wants to see how it is configured, including its name, model, system prompt, skills and tools, sends an HTTP GET request to `/v1/agents/{agent_id}` on the Claude API. That operation is named Get Agent. It is in beta, and each call returns the one agent whose ID appears in the path.

```
GET /v1/agents/agent_011CZkYpogX7uDKUyvBTophP
```